**My company competes with a few others in an MCP working discussion. Our lawyer asked whether any antitrust rules govern these meetings. What do I tell her?**

Two sets of rules apply. The Model Context Protocol (MCP) is organized as Model Context Protocol a Series of LF Projects, LLC. Because of that, the LF Projects policies, including the LF Projects antitrust policy, apply to all participants. In addition, the MCP project has its own Antitrust Policy, which sets out how meetings and standard-setting discussions are conducted. Your situation is a common one in the project, since participants often work for competing organizations. Your lawyer can find the LF Projects policies at https://www.lfprojects.org/policies/.